While editing video in another window, Noor sets a kitchen timer to remind herself to check on Claude's long refactoring job. She also has a recurring check running and doesn't want an alert every time it completes a round.

Claude Code can replace the timer. While agent view is open, Claude Code sends a notification through her configured terminal notification channel when a local background session starts needing input, finishes, or fails. Agent view is the research preview screen for background sessions:

```bash
claude agents
```

Scheduled sessions are quieter. A session that runs on a schedule, such as a `/loop` session, notifies only when it needs input, so Noor's recurring check won't alert her after each round. She does need to leave agent view open, because these notifications are sent while it's open.